**Keeping a customer who doesn't qualify**

Part of your customer base falls outside eligibility for Enterprise Frontier Safeguards (EFS) or for zero data retention (ZDR, available on certain models), and your product gives people open-ended use of Claude. You don't have to turn these customers away. What changes is the terms: you serve them with standard data retention and human review instead. This is the option Claude Platform leaves open for ineligible end customers of a promptable offering.